**When earlier settings decisions reopen for a new product**

Some new Claude products arrive with settings or connectors that belong to them alone, and some need grants more specific than the ones an organization has already issued. In a Claude Enterprise deployment, a product with its own settings or connectors means the administrator repeats the earlier decisions on those topics for it. The per-product check that catches both cases, the bundled settings and connectors and the need for finer grants, is the question "What does it carry?".